**Catching a fold's spillover into other domains**

Turning one subagent into a skill and tools can alter how the main agent treats questions that belong to subagents still in place. Finding that effect takes more than checking the folded domain's own tasks. Traces are worth opening for every task whose result declined, for every task the variant comparison names under "Paths that changed", and for tasks from domains that have a tool in common with the folded subagent, passing ones included. Anthropic's single-agent-loop-kit gives this list in Step 3, "Fold a subagent into the main agent".